**Task: the data type in MCP SEP-1686**

A task represents the execution state of a request in SEP-1686 (Tasks), a Model Context Protocol proposal created 2025-10-20. Its metadata includes four fields:

- `taskId`: the unique identifier for the task
- `keepAlive`: milliseconds that results are kept available after completion
- `pollFrequency`: suggested milliseconds between status checks
- `status`: the current state of execution

The definition describes the experimental tasks feature shipped in the `2025-11-25` specification. SEP-1686 is retained as a historical record, and the draft specification relocates tasks to the `io.modelcontextprotocol/tasks` extension.